**Q: I'm about to move my project from a 0.x release of the Anthropic Python SDK to 1.0. Is that just a version bump, or can things break?**

Things can break, so review the changes before upgrading. Version 1.0.0 of the Anthropic Python SDK (anthropic-sdk-python), released on 2026-08-20, was flagged as a breaking release. Its headline change was upgrading the client to httpx2, and it also shipped some minor breaking changes. The details of those changes are in the migration guide kept in the SDK's repository, so read that guide before you cross the 1.0.0 line. The release just before it was 0.125.0, dated 2026-08-19, and the next one was 1.1.0, dated 2026-08-26.